A startup founder wrote a plan for her own app, yet the agent keeps building the sample app instead. In the archived riv2025-long-horizon-coding-agent-demo, which builds applications from GitHub issues, the choice of app is controlled by `PROJECT_NAME`. The Makefile sets it, with `canopy` as the default, and it travels as an environment variable through Bedrock AgentCore into the container.

Inside the container, the orchestrator script `bedrock_entrypoint.py` reads the value like this:

```python
os.environ.get("PROJECT_NAME", "canopy")
```

Because `canopy` is also the fallback in that call, a missing variable leads to the Canopy demo app. The orchestrator then passes `--project {project_name}` to `claude_code.py`, the session manager, which loads files from `prompts/{project_name}/`. To select her own project, the founder launches with its name, once her prompt files are in a rebuilt and pushed Docker image:

```bash
make launch PROJECT_NAME={project-name}
```